**List Connector Requests**

List Connector Requests is a method of the Connectors API in the Claude API, called as `GET /v1/organizations/connector_requests`. It returns an organization's Connector Requests, each of which gathers what members have asked for in claude.ai's connector directory for one connector. Results are sorted with the most recently requested first. The Connectors API is in beta and is available only to Claude Enterprise organizations, and not to organizations with HIPAA readiness enabled.